# How to switch a Claude Sonnet 5.5 request from adaptive thinking to no up-front thinking

These steps start from a Claude API request for `claude-sonnet-5-5` that uses adaptive thinking at the `max` effort level. The relevant part of the JSON body is:

```json
{
  "model": "claude-sonnet-5-5",
  "thinking": {"type": "adaptive"},
  "output_config": {"effort": "max"}
}
```

1. **Set the type to `between_tools`.** Claude Sonnet 5.5 takes this value in place of `"disabled"`. The model then does not think before responding, and the short updates it writes between tool calls come back as `thinking` blocks.

2. **Strip the object down to one key.** If your code adds `display`, `budget_tokens` or `block_binding` to `thinking`, stop adding them. None of the three is permitted with `"between_tools"` or `"disabled"`, and any one of them draws a 400 `invalid_request_error`. The correct object is `{"type": "between_tools"}` here, and `{"type": "disabled"}` on a model that accepts that value.

3. **Bring effort down to `high` or lower.** Without thinking, Claude Sonnet 5.5 refuses `xhigh` and `max` with a 400 `invalid_request_error`. Claude Opus 5 and Claude Haiku 5.5 have the same upper limit when their thinking is off.

The finished fragment looks like this:

```json
{
  "model": "claude-sonnet-5-5",
  "thinking": {"type": "between_tools"},
  "output_config": {"effort": "high"}
}
```

Skipping step 3 produces an error saying that the effort level is not supported "when thinking is disabled on this model". That phrase can be confusing, since the request never contains the value `"disabled"`. In the effort errors, it includes `"between_tools"`, so the message does describe this request.